A platform engineer named Oyelaran needs one extra beta value sent when Terraform lists memory stores, and he is unsure whether he has to repeat the values that already go out. In the Anthropic Terraform provider (public beta), the `anthropic_beta_bedrock_memory_stores` data source has an optional `betas` argument, a List of String, for values to send in the `anthropic-beta` header. Those values are additions. The value `managed-agents-2026-04-01` is always sent, and the provider's own `betas` are sent as well, so he lists only the extra value.

```hcl
variable "extra_beta" {
  type = string
}

data "anthropic_beta_bedrock_memory_stores" "stores" {
  betas = [var.extra_beta]
}
```

The header then carries `managed-agents-2026-04-01`, whatever the provider's `betas` holds, and the value of `var.extra_beta`. If he omits `betas` from the data source, the first two still go out.